**Q: New coordinator here. What do you call someone who consents to a trial but turns out not to qualify, and does the protocol have to mention them?**

That person is a screen failure. The NIH-FDA Phase 2/3 clinical trial protocol template, included in the clinical-trial-protocol skill in Anthropic's anthropics/healthcare repository, applies the term to participants who consented to the trial but did not meet one or more required criteria during screening. Its example text describes them as participants who consent but are not subsequently randomly assigned to the study intervention or entered in the study. Section 5.4 Screen Failures should indicate how they will be handled, including, when applicable, the conditions and criteria under which re-screening is acceptable.